Suppose a member asks for the Developer role and the request is dismissed, leaving everything else about that member as it was. The Claude Compliance API still logs the outcome in the activity feed returned by `GET /v1/compliance/activities`, because the answer to a request for admin action is recorded whether or not anything else about the member changed. Approvals and dismissals share one activity type, which is named `admin_request_resolved`.